An engineering manager wants to know how often her developers keep the file changes that Claude Code proposes and how often they turn them down.

Two objects in the Claude platform's beta organization Analytics API carry those numbers. `BetaAnalyticsToolActions` holds per-tool accepted and rejected counts for Claude Code file modification tools. `BetaAnalyticsToolActionCounts` holds the counts for a single Claude Code tool type, in two fields:

```
accepted_count: number
rejected_count: number
```

`accepted_count` is the number of tool proposals accepted, and `rejected_count` is the number of tool proposals rejected. Since the counts are kept per tool, the manager can compare the two numbers for one tool type at a time and see whether proposals from one file modification tool are rejected more often than those from another.